Because the tunnel URL of the claude-cookbooks research agent on Modal is public, Anthropic's example server protects its messages endpoint with a bearer token. Requests to `/health` need no token, and no other endpoint is open. A client finds both values it needs, the address and the token, in the `url:` and `token:` lines printed by the deploy script, `modal_app.py`.